Claude Code, Anthropic's AI coding assistant, handles failing tests on its own in the test automation workflow at Ramp, a financial operations platform. Anthropic's customer story on Ramp describes three steps: Claude Code independently analyzes the test failures, makes the necessary adjustments to the code, and reruns the tests. It repeats this until everything passes, working through interfaces that fit Ramp's existing development environment.